**A truncated article marked as a success**

A publishing job stores every successful result from a Claude Message Batch and later finds that one article breaks off midway. If the request had the Resumable Messages beta enabled, a pause is one explanation, since paused requests are listed with the `succeeded` results. The job should inspect each message before treating it as final. A pause is confirmed, and the resumption token is found in `token`, when `stop_details` includes `resumption` with its `type` set to `available`.